Claude's 1-hour prompt cache, which costs 2x the input price to write against 1.25x for the 5-minute default, earns its premium when pauses are frequent enough. The any-model rule has two conditions: about 1 gap in 20 or more falls between 5 minutes and an hour, and few gaps run past an hour. Loops that wait on a person are the typical case. The threshold includes a margin, since token counts put break-even near 1 turn in 30 on Claude Sonnet 5.5 and Claude Opus 5.5. Model-specific rules take precedence over this one.